When a Claude Enterprise member's permissions should follow from group membership, with each group's attached custom roles granting them, the organization role to give is `managed`. Plan the key's scopes before automating that assignment through the Admin API. The usual scope for member and invite writes, `write:members`, covers only part of it. Since groups supply this member's permissions, the key also needs the group write scope, `write:rbac_groups`.